# Controlling tools in the Python Agent SDK

The Python Agent SDK (`claude-agent-sdk`) configures a Claude Code session through the `ClaudeAgentOptions` dataclass. Several of its fields govern tools, and each answers a different question.

**What is the tool set?** `tools` holds the tools configuration. Its type is `list[str] | ToolsPreset | None` and its default is `None`. Passing `{"type": "preset", "preset": "claude_code"}` gives the session Claude Code's default tools.

**What runs without asking?** `allowed_tools`, a list of strings that defaults to `[]`, names tools to auto-approve, apart from certain calls that still need approval. The name can mislead: the list does not limit Claude, which can still call the session's other tools. One side effect is that naming a task-tracking tool here makes Claude Code opt the session in to those tools.

**What is blocked?** `disallowed_tools` (also `[]` by default) denies tools in two ways. A bare name such as `"Bash"` takes the tool out of Claude's context. A scoped rule such as `"Bash(rm *)"` keeps the tool available and denies matching calls, for the command as written, in every permission mode, `bypassPermissions` included.

**How are the remaining calls handled?** `permission_mode` (`PermissionMode | None`, default `None`) sets the permission mode for tool usage. `permission_prompt_tool_name` (`str | None`, default `None`) names an MCP tool to use for permission prompts.

**When does your own code decide?** `can_use_tool` takes a `CanUseTool` callback and defaults to `None`. It is invoked only when the permission flow falls through to a prompt. Calls already auto-approved by `allowed_tools`, allow rules, or `permission_mode` never reach it. An allow rule does not pre-approve the actions that no mode auto-approves.

```python
from claude_agent_sdk import ClaudeAgentOptions

options = ClaudeAgentOptions(
    tools={"type": "preset", "preset": "claude_code"},
    allowed_tools=["Edit"],
    disallowed_tools=["Bash(rm *)"],
)
```